Verification state is what a verifier of the Access Transparency transparency log carries from one run to the next; in Anthropic's `axt-verify` tool it is the file passed with `--state`. For a parent organization checking several enrolled children, this state cannot be shared. Each child organization gets its own verification run and its own state. The parent-organization key is different: the same key may be used in all of those runs. The transparency log is a beta feature read through the Compliance API.